**I only have a project ID. How do I list that project's chats?**

*First week with the Claude Enterprise Compliance API. I've got a `claude_proj_` ID and nothing else.*

You need user IDs as well. For a classic project, which bundles chats, the request is List chats with both filters:

```
GET /v1/compliance/apps/chats?user_ids[]={user_id}&project_ids[]={project_id}
```

The `project_ids[]` filter requires at least one `user_ids[]` value, so the project ID can't be used on its own. Enumerate user IDs through List organization users, then pass them in `user_ids[]` next to the project ID.

Authenticate with a Compliance Access Key (`sk-ant-api01-...`) that has the `read:compliance_user_data` scope. Admin API keys (`sk-ant-admin01-...`) get 403 Forbidden on the chat endpoints.